**`tools/list` in the Model Context Protocol**

`tools/list` is the request that a Model Context Protocol (MCP) client sends to learn which tools a server offers. In protocol version 2026-07-28 it has no required parameters of its own: the client supplies only the standard `_meta` fields that travel with every MCP request. One optional parameter exists, `cursor`, which is used for pagination. This request omits it:

```json
{
  "jsonrpc": "2.0",
  "id": 2,
  "method": "tools/list",
  "params": {
    "_meta": {
      "io.modelcontextprotocol/protocolVersion": "2026-07-28",
      "io.modelcontextprotocol/clientInfo": {
        "name": "example-client",
        "version": "1.0.0"
      },
      "io.modelcontextprotocol/clientCapabilities": {
        "elicitation": {}
      }
    }
  }
}
```